**Q: A colleague claims that Anthropic's Small Business plugin scores company fit more reliably on Zoho CRM leads than on HubSpot leads. Is she right?**

She is, according to the plugin's `crm-of-record.md`. A Zoho CRM lead carries its own company name in a plain `Company` field, so company fit, one of the dimensions used to score a lead, is readable straight off the lead.

HubSpot needs a second hop to the contact's associated company record. When that association is missing, the company-fit dimension silently scores flat. The file concludes that company fit is more reliable where Zoho is the CRM of record, the one CRM the skills read.

Salesforce also has a plain `Company` field on the lead. On a contact it uses `AccountId` → `Account.Name`.